A CI workload gets admin access to an Anthropic organization through a federation rule with `oauth_scope: org:admin` that targets a service account whose `organization_role` is `admin`. That one rule must be created by a human in the Claude Console. The Claude Admin API otherwise lets you create, list and archive rules, provided the caller presents an `org:admin` bearer token and not an API key. The entry points are `ant beta:organization:federation:rules` in the CLI, `client.beta.organization.federation.rules` in Python and `/v1/organizations/federation_rules` over HTTP.